**Q: I built some custom roles on our Claude Enterprise plan before there was a Chat toggle. I figured those older roles don't include chat since I never ticked it. Right?**

They do include it. The Chat capability, which gives access to chat on the web, desktop, and mobile apps, is enabled by default for all custom roles. That includes roles created before the capability was added.

To restrict chat for a specific role, edit the role in Organization settings > Roles and toggle Chat off. A member has a feature if any of their custom roles grants it, so someone with several roles keeps chat until it is off in each one. The change affects only members whose role is set to "Custom."